community-triage is one of the components included in the Bolta for Social Media plugin on the Claude marketplace. It takes the comments and mentions waiting for the user and sorts them into three groups: reply, leave, or hand to a person. The results are ranked by urgency and by buying interest. Its listing says to use it when 10 or more reply drafts, comments or mentions are waiting.